**Producing the binary that Claude for Desktop launches**

Claude for Desktop starts the Model Context Protocol (MCP) tutorial's Go weather server by running a compiled executable, so the code has to be built before the server can be tested there. The executable ends up at `./weather` inside the project directory. With Go 1.25 or higher installed, the command that creates it is the following:

```bash
go build -o weather .
```